A push or a comment resumes Claude Code's PR Steward on a GitHub pull request where it wrote `PR Steward is paused on this pull request: this repository has reached its monthly spend limit`. The `@claude steward` command is the step to use where it wrote `PR Steward hasn't started: this repository has reached its monthly spend limit`. Both steps come after the block is cleared, which happens when the first of the month arrives in UTC or when an Owner raises the repository's monthly spend limit.